HIPAA-readiness, which relates to the US health information law HIPAA, applies on Enterprise only and not on Team, according to Anthropic's description of its session for nonprofit admins. That point is taught alongside guidance on how to think about donor, client and health information. The session is the on-demand webinar "Claude for Nonprofits: An Admin's Guide to Data Handling and AI Policy".